Before recommending a travel add-on for Claude to his colleagues, an operations analyst wants a full inventory of the tools it comes with. The Claude marketplace listing for Otto Travel, a plugin for business travel, names 17 tools in total. Eight concern flights, hotels and rental cars: `search_flights`, `query_flights`, `book_flight`, `search_hotels`, `get_hotel_rooms`, `book_hotel`, `search_cars` and `book_car`. Four concern preferences and loyalty programs: `read_preferences`, `write_preference`, `read_loyalty_programs` and `write_loyalty_program`. The remaining five, outside those groups, are `get_bookings`, `get_booking_detail`, `cancel_booking`, `task_status` and `read_skill`. The analyst can copy those three groups into his note and confirm that eight, four and five add up to the 17 tools listed.